The `clients` Map in the complete `@zoom/rtms` example of the partner-built Zoom plugin's SDK Quickstart stores one client per stream, keyed by `payload.rtms_stream_id`. A start event for a stream that already has a client is skipped, which prevents duplicate connections. A stop event triggers `client.leave()` and deletes the entry, and `onLeave` deletes it as well.

```javascript
const RTMS_EVENTS = ["meeting.rtms_started", "webinar.rtms_started", "session.rtms_started"];
const RTMS_STOP_EVENTS = ["meeting.rtms_stopped", "webinar.rtms_stopped", "session.rtms_stopped"];
const clients = new Map();

rtms.onWebhookEvent(({ event, payload }) => {
  const streamId = payload?.rtms_stream_id;

  if (RTMS_STOP_EVENTS.includes(event)) {
    const client = clients.get(streamId);
    if (client) {
      client.leave();
      clients.delete(streamId);
    }
    return;
  }

  if (!RTMS_EVENTS.includes(event)) return;
  if (clients.has(streamId)) return;

  const client = new rtms.Client();
  clients.set(streamId, client);
  client.onLeave((reason) => {
    clients.delete(streamId);
  });
  client.join(payload);
});
```